Eleven calls in a dog-grooming franchise's chat service carry a randomness value, and nobody recalls why. The engineer upgrading to the `anthropic` Python SDK 1.x, where `temperature`, `top_p` and `top_k` are no longer method arguments, would like to preserve all eleven to be safe.

The default runs the other way: delete them. A setting earns its place only when three things are true at once. The code will still send API version `2023-06-01` after the upgrade. The call pins a model that accepts sampling parameters, such as Claude Opus 4.6, Sonnet 4.6 or Haiku 4.5. And the code visibly relies on the value, as with a documented determinism requirement or an A/B test on temperature.

A value nobody can explain fails the third condition. Any call that does pass sends its setting through `extra_body`, and should be listed in the upgrade notes.